**Q: Checklists, regression, triage: does the Runway (runway.team) connector for Claude cover these?**

It has tools named for all three. The Runway (runway.team) connector for Claude gives AI agents access to your Runway instance so that a team can automate, coordinate and monitor mobile app releases. For checklists, it includes `create_checklist_item` and `get_checklist_item`. For regression, it includes `create_regression_items` and `create_regression_step_checklist_item`, the second of which carries both "regression" and "checklist" in its name. For triage, it includes `create_triage_issue`. Of these five tools, four start with `create` and only `get_checklist_item` starts with `get`.